**Code w/ Claude 2026 Tokyo: An Overview of the Program**

Code w/ Claude 2026 Tokyo was an event of keynotes, demos and conversations with the teams behind Claude. Its schedule ran in Japan Standard Time, opening with check-in and breakfast from 08:30 to 09:30 and ending with a closing reception from 15:45 to 18:00.

Talks were divided between two stages, the Founder stage and the Builder stage. The agenda also listed a workshop, "Tool, skill, or subagent? Decomposing an agent that outgrew its prompt," led by Karan Sampath of Anthropic from 14:00 to 14:45. Alongside the talks, demos and office hours ran for the whole day. The two worked differently: anyone could drop by a demo between sessions, whereas office hours had to be reserved by signing up in advance.

One session covered rewriting Bun in Rust. Jarred Sumner, who created Bun, explained the reasons his team moved Bun to Rust and the way they carried out the rewrite, using dynamic workflows in Claude Code.

English was the main language of the sessions, and the agenda marked the ones given in Japanese, such as Yuta Hayashi's Builder stage talk "How to integrate Claude into your daily life." Live simultaneous interpretation ran in both directions for the entire event. Office hours were conducted in English. The keynotes, demos and conversations were recorded and offered for replay.